An IT administrator at a factory hears that Claude for Manufacturing now publishes pages that refresh on each run. He asks whether the plugin has started writing into the company's SharePoint or its ERP. According to the plugin's `live-dashboard.md`, publishing a live dashboard "is not a write to M365 or to any system of record." The reason is where the pages live: the Operations Command Center and the Quality Register go to the Claude artifact store, which belongs to the user's Claude account. The plugin's M365 read-only rule, set in `artifact-style.md`, stands unchanged. Nothing about the dashboards gives a skill a write path into SharePoint, Teams, the ERP, the CMMS (the maintenance system) or the quality system.